**Q: Where exactly is the wall between train and test enforced in `/claude-api hillclimb`?**

At the hand-off to analysis. The Analyze step, which reads failures and proposes the next change to your Claude app, is given only the files of the train split, so held-out test cases never shape a proposal. The disk is not where the wall sits. Each eval run saves a transcript for every case, test cases included, as `vN/traces/<id>_rep<k>.json`, with `vN` the round's folder and `k` the rep. Leaving test traces unwritten would break two things that depend on them: the report and the before/after pairs. Save everything, and control what the Analyze step receives.